# What the Claude Agent SDK runs when an agent starts

The Claude Agent SDK is a standalone package, available for TypeScript and Python, that puts Claude Code's autonomous agent loop inside an application you build. Your code gets programmatic control over the agent's tools, permissions, cost limits, and output. Each of the two SDKs ships with a native Claude Code binary, so most installs work without installing Claude Code separately. Some installs are exceptions and do need a separate Claude Code install.

The loop that the SDK starts is the same execution loop that powers Claude Code. Claude evaluates the prompt, calls tools to act, receives what the tools return, and goes around again until the task is complete.

Two points in this cycle are fixed: the opening and the close.

**Opening.** Claude is given four things: your prompt, the system prompt, the tool definitions, and the conversation history. The SDK reports the start of the run by yielding a `SystemMessage` whose subtype is `"init"`, and that message holds the session metadata.

**Close.** The loop stops when a response from Claude contains no tool calls. The SDK yields that text response as a final `AssistantMessage` and then yields a `ResultMessage`. The `ResultMessage` carries the final text, the token usage, the cost, and the session ID.

Between those two points, the work alternates between Claude deciding what to do and the SDK running the tools that Claude requested. The cycle keeps repeating for as long as Claude's responses include tool calls, unless a turn or spending limit that you set stops it first.